Anthropic's financial services guide to building autonomous AI agents suggests staffing beyond the technical team, measured in full-time equivalents (FTE). Its business stakeholder group consists of 1-2 business analysts, 1 product owner and 0.5-1 training lead. Its risk and compliance group has three roles at 0.25 FTE each: a model risk manager with SR 11-7 expertise, a compliance analyst with experience of FINRA/SEC regulations and AI governance, and information security.